A team runs a math tutoring app on the Claude API. Its main model is Claude Sonnet 4.6 with adaptive thinking, and the team is adding a tier on Claude Haiku 4.5, where Claude reasons within a fixed token allowance. One engineer has started writing a second response parser and a second cost calculator for that tier.

Separate rules aren't needed. The fixed-allowance mode is extended thinking (thinking type `"enabled"` with `budget_tokens`), and four things about it follow the same rules as adaptive thinking: its thinking blocks, their display, streaming, and billing. What the team already knows about handling thinking blocks in a response, showing them, streaming them, and how thinking is billed carries over to the Claude Haiku 4.5 tier. The difference lies in the request, which sets a budget. Extended thinking is deprecated, but Claude Haiku 4.5 has no adaptive thinking.